`/pdf-viewer:open`, from the PDF Viewer plugin in Anthropic's anthropics/knowledge-work-plugins repository, handles arXiv links specially. A link of the form `arxiv.org/abs/...`, which is an arXiv abstract link, is converted automatically to the PDF URL. For other web sources the command expects a direct HTTPS link to the PDF rather than a landing page, so the conversion is listed specifically for arXiv.